**Reading a threshold compaction loop line by line (Python SDK)**

Threshold compaction, a beta feature of the Claude Messages API, makes the API summarize older context once a request's input tokens reach a trigger that you set. The summary comes back as a `compaction` block. A long conversation can then go on from that summary alone, or the application can pause after compaction and put recent turns back, word for word, behind the block. This listing takes the first route.

```python
client = anthropic.Anthropic()
messages: list[dict] = []

def chat(user_message: str) -> str:
    messages.append({"role": "user", "content": user_message})
    response = client.beta.messages.create(
        betas=["compact-2026-01-12"],
        model="claude-opus-5-6",
        max_tokens=16000,
        messages=messages,
        context_management={"edits": [{
            "type": "compact_20260112",
            "trigger": {"type": "input_tokens", "value": 100000},
        }]},
    )
    messages.append({"role": "assistant", "content": response.content})
    return next((block.text for block in response.content if block.type == "text"), "")
```

**`betas` and `context_management`.** The beta name and the `compact_20260112` edit opt the request in, and the trigger places compaction at 100,000 input tokens.

**`max_tokens=16000`.** The number may look large for a chat reply, but it does double duty. The summary is capped by the same value, so a generous setting leaves room for a long one.

**The second `append`.** What goes into the history is `response.content`, the whole list of blocks. Any `compaction` block travels along without special handling, which would not happen if only the reply text were stored.

**The `return`.** The reply is chosen by block type. The expression yields the text of the first `text` block, and the `""` default covers a response that has no text block at all.